# How Claude Platform divides large topics across pages

Some Claude API subjects fit on one documentation page, and others form a small family. Streaming has one main guide: event types, SDK examples and best practices are at `https://platform.claude.com/docs/en/build-with-claude/streaming.md`.

Caching comes as a pair. One page teaches prompt caching itself and the use of `cache_control` (`https://platform.claude.com/docs/en/build-with-claude/prompt-caching.md`). The other covers cache diagnostics, the feature for learning why a request missed the prompt cache, and notes any beta header required (`https://platform.claude.com/docs/en/build-with-claude/cache-diagnostics.md`).

Thinking configuration takes three pages, all under `https://platform.claude.com/docs/en/build-with-claude/`. A developer working with `budget_tokens` wants `extended-thinking.md`, which gives that parameter's requirements, the other extended thinking parameters and usage examples. Setup for adaptive thinking, its effort levels and examples for Claude Opus 5.6 are in `adaptive-thinking.md`. The per-model thinking configuration and the relation between thinking and effort are in `thinking.md`.

Tool use lives in a different folder, `https://platform.claude.com/docs/en/agents-and-tools/tool-use/`. Its `overview.md` explains the schema for defining a tool, the `tool_choice` options and the handling of tool results. Async tools have seven pages of their own beside it:

- `async-tools.md`
- `make-tool-calls-async.md`
- `async-tool-loop.md`
- `handle-async-tool-output-safely.md`
- `manage-async-tool-calls.md`
- `async-tools-with-other-features.md`
- `async-tool-errors.md`

A question about `tool_choice` therefore goes to the overview, and a question about async tools goes to one of the seven.